**Set-aside rules for actions, skipped statuses, and absent controls**

Set-aside rules remove items before stored attestation activities are compared with Compliance API Security posture results. Activities drop out when `action` is anything besides `attested`, `changed`, `renewed`, `cleared`, or `lapsed`, and each new value is flagged for review once. Response entries are skipped when `status` is `descriptive`, `not_applicable`, or `not_evaluated`; a `not_evaluated` run does not count for that control. An activity whose control has no response entry is reported as not in the response, never as `passed`.